The Configuration tab of the Claude app in OneLogin holds the SAML values that Claude provides for single sign-on. Three fields are filled in there: Audience (EntityID), ACS (Consumer) URL, and ACS URL Validator. The validator is either a regex or an exact match of the ACS URL. All three values come from the WorkOS setup flow in the Claude organization's settings. The step is the same for Team plans, Enterprise plans, and Console organizations with a parent organization.